Suppose a developer has a financial report of 800 pages and wants Claude to answer specific questions about it. The report holds the answers, yet handing over the entire text risks running into limits and overwhelming the model, which hurts performance. What the developer needs is a way to deliver the relevant content and skip the rest. Retrieval Augmented Generation (RAG) is the technique built for this job, since it selects only the portions of the report that bear on each question.